Version 0.17.x marks a cutoff for idle cleanup in self-hosted Claude Managed Agents. Idle cleanup deletes a session's `/workspace` files after a set idle time, and on 0.17.x or any older release it can remove files that you still need. A deployment rolled back to one of those releases leaves cleanup disabled for its entire stay there. The limit returns only once you have upgraded again.